`use-case-triage`, a skill from the privacy-legal plugin in Anthropic's claude-for-legal repository, has a set answer to "The vendor handles all the privacy." The vendor handles the infrastructure, it says, but the company is still the controller, the party determining the purposes of the processing. If personal data flows to the vendor, a DPA (data processing agreement) is required, and triage still applies to the purpose.